Ingrid runs support tooling and forwards bug tickets to Claude. Her dashboard needs to show which tickets Claude has really picked up, but all she can see is that her server sent them.

She is using a Claude Code channel, an MCP server that pushes events into a session. Channels are in research preview, and Team and Enterprise organizations must turn them on explicitly. Claude Code doesn't acknowledge channel notifications, so confirmation has to be built into her server in two parts. First, the server tracks event state itself, for example by recording each ticket as pending when it is sent. Second, it exposes a reply tool, a standard MCP tool that Claude can call to report status back. When that call comes in, the server updates the ticket's record. The tool requires `tools: {}` in the `Server` capabilities, tool handlers, and an `instructions` string telling Claude when to call it.